**When a Zoom code or refresh token no longer works**

An app that presents Zoom with an expired or previously used authorization code or refresh token has to start the OAuth flow again or have the user re-authenticate. Zoom signals this situation with the error `invalid_grant`. In the example from the Zoom plugin's authentication-flows guide, part of Anthropic's knowledge-work-plugins repository, a failed call to `refreshAccessToken(refreshToken)` is checked for this value, treated as a revoked or expired refresh token, and answered by redirecting the user:

```javascript
if (error.response?.data?.error === 'invalid_grant') {
  redirectToOAuthFlow();
}
```